**Q: Backstory plugin: anything besides account and opportunity tools?**

Eight more of its 18 tools fall outside those two groups. Four tools in the Backstory plugin for Claude are named for records: `fetch_records`, `find_record_by_crm_id`, `preview_records`, and `top_records`. The last four have names that mention no account, opportunity, or record, and they are `backstory_home`, `get_engaged_people`, `get_scorecard`, and `situation_search`. Backstory is the Claude marketplace plugin that connects Claude to a team's deal and account history, and its listing shows all of these tools by name only.